**Q: We share a Linux machine. Can other accounts read the auth token for Claude Code's VS Code connection? Also, I can't find it in `~/.claude/ide/`.**

On macOS and Linux, the lock file that holds the token has `0600` permissions, so only the user running VS Code can read it. The token authenticates the Claude Code CLI to the `ide` MCP server, the local server that the Claude Code VS Code extension runs.

The normal location is `~/.claude/ide/<port>.lock`. If the file isn't there, check how VS Code was launched. When VS Code starts with `CLAUDE_CONFIG_DIR` in its environment, the lock file is written to `$CLAUDE_CONFIG_DIR/ide/` instead of `~/.claude/ide/`.